A parking app lets drivers type something like "two hours near the stadium" and turns it into search filters. The task is tiny, and any delay is noticeable at the curb. The developer calls Claude Opus 4.8 and wants the fastest possible turnaround.

The `low` level of the effort parameter is reserved for this kind of work: short, scoped tasks and latency-sensitive workloads that are not intelligence-sensitive. Effort trades capability for speed and cost, and turning a phrase into filters needs little capability.

The app also has a feature that compares monthly permits with daily rates across a commuter's irregular schedule. That is moderately complex, and Claude Opus 4.8 at `low` carries some risk of under-thinking on such tasks. If the comparisons come out shallow, the developer should raise effort to `high` or `xhigh` for that feature and leave filter parsing at `low`.